A high school economics teacher has three lessons coming up: one on weighing trade-offs, one on how different groups viewed a policy, and one comparing several accounts. He asks which organizer suits each for students who need support. The social studies reference of Anthropic's `k12-lesson-differentiation` skill gives a pairing for all three. Economic decision-making and trade-offs call for a cost-benefit or scarcity organizer. Multiple perspectives or point of view call for a two-column perspective organizer. Comparative or synthesis thinking calls for a T-chart or an evidence synthesis matrix. These are primary scaffolds, the main support picked for a task, and the reference has them chosen by the disciplinary thinking type involved, not by grade level. Each should leave the thinking itself to the student.